Members of a community makerspace ask a chat assistant vague things such as "Can I cut acrylic on Saturday?" The answer could depend on the machine calendar, the training roster or the materials list, and the developer wants Claude to work out which function applies and what its output means.

On the Claude API, thinking can run alongside tool use, so Claude reasons through tool selection and through processing the results. A request includes both `tools` and a thinking setting such as `thinking: {"type": "adaptive"}`. Two limitations apply:

1. **`tool_choice` is restricted.** Manual extended thinking (`thinking: {"type": "enabled"}`) supports only `{"type": "auto"}`, the default, or `{"type": "none"}`. Adaptive thinking accepts forced tool use except on certain models, and a forced call skips thinking.
2. **`thinking` blocks must return.** During tool use, the last assistant message's `thinking` blocks go back to the API. Resending the response's whole `content` array unchanged does that.